Searches by a board-game rules assistant return nothing, and every attempt to open a publisher's page ends in an error, although library installs and tool servers work. Its Claude Managed Agents environment carries this deny-by-default policy:

```json
{
  "networking": {
    "type": "limited",
    "allow_package_managers": true,
    "allow_mcp_servers": true
  }
}
```

Both switches are on, but `allow_package_managers` and `allow_mcp_servers` add no hosts for the `web_search` and `web_fetch` tools. Under `limited` networking those tools are governed by `allowed_hosts`, and when it lists no hosts, no `web_fetch` or `web_search` call returns a page or a search result. The developer adds the publishers' hosts to `allowed_hosts` and lists the same sites in each tool's `allowed_domains`, on its `configs` entry in the agent toolset. Those hosts also become reachable from the sandbox.